A latency chart with a healthy middle and a few extreme stragglers needs an explanation before a fix. On the Claude API, three causes map to three responses. If tasks stall, look at retry settings, headroom under rate limits, and taking compaction off the user's path. If the work is simply long, use limits and signals, accepting that a triggered stop loses the answer. If the cause is variance, use hedged requests, which pay for a second attempt on every task that reaches the deadline.